The `cold-start-interview` skill of the commercial-legal plugin in Anthropic's claude-for-legal repository warns Claude against three mistakes among its failure modes. It should not write a generic playbook; when an answer is as vague as "reasonable market terms", it should push gently for a number. It should not promise things the plugin's other skills can't deliver, and should check which skills exist before offering them. It should not run the interview every session either: it checks the plugin config first, and if that is populated, setup is done.